`CreateWorkspace`, `UpdateWorkspace`, and `ArchiveWorkspace` are the three IAM actions to deny on Claude Platform on AWS when no write under `/v1/organizations/workspaces` should get through. `ArchiveWorkspace` has to be on that list because workspaces support archiving in place of hard deletion, and a deny on `aws-external-anthropic:Delete*` does not block it. A principal under that wildcard deny can still archive a workspace if the action is otherwise allowed.